Marta maintains a C++ service on a Linux server that joins video sessions for a tutoring company, and she wants her code to be told when something happens in a session. The Zoom Video SDK Linux API reference, part of the partner-built Zoom plugin in the GitHub repository anthropics/knowledge-work-plugins, gives `IZoomVideoSDKDelegate` as the interface for this. It holds the event callbacks for session events. Every method in it returns `void` and is declared pure virtual (`= 0`), so Marta writes a class that derives from it and supplies the method bodies herself.

She then hands an instance of that class to the main SDK object, `IZoomVideoSDK`, through `addListener`, and takes it off again with `removeListener`:

```cpp
// IZoomVideoSDK
virtual void addListener(IZoomVideoSDKDelegate* listener) = 0;
virtual void removeListener(IZoomVideoSDKDelegate* listener) = 0;

// IZoomVideoSDKDelegate: the shape that every callback follows
virtual void onSessionJoin() = 0;
```